Whenever a bug report arrives, Olu copies the issue text into a chat window, then pastes the answer back into GitHub for his mobile team. He would rather have teammates call for help right where the discussion happens and watch the work unfold there.

Interactive mode of the Claude Code GitHub Action does this. It applies when the workflow provides no `prompt` input. Claude waits for the trigger phrase, which is `@claude` by default, and responds to the request that comes with it. The phrase can appear in an issue or pull request comment, in a pull request review, or in the body or title of a newly opened issue.

Progress and results appear as a comment on the triggering issue or pull request, and Claude updates that comment as it works. The person asking normally needs write access to the repository, or the run fails.